**Our Claude Desktop SSO app registration has one redirect URI. Some of our developers also use Claude Code in the terminal against the same LLM gateway. Is one enough?**

That depends on two conditions. You need a second redirect URI on the identity provider application when you manage the Claude Desktop gateway configuration from the Enterprise Admin Console and your developers also sign in to the gateway from Claude Code in the terminal.

Your developers meet the second condition, so check where the configuration is managed. If it's the Enterprise Admin Console, add the second URI. It goes in addition to the one Claude Desktop uses, which for Microsoft Entra ID is `http://127.0.0.1/callback` under the **Mobile and desktop applications** platform.